An agent that is meant to run autonomously needs more than its own definition. It needs an environment to run in, credentials, initial events and, optionally, a schedule. Claude Managed Agents (beta) ties these pieces to an agent in one configured instance called a deployment. Only the schedule is described as optional, and a deployment whose schedule is cleared is manual-only. In Claude API responses this object is named `BetaManagedAgentsDeployment`.